**Where a channel's `slch_` identifier appears**

A channel's identifier, recognizable by its `slch_` prefix, is exposed as a read-only string named `slack_channel_id` on the Slack workspace resource of the Anthropic Terraform provider (public beta). In that resource, `anthropic_beta_claude_tag_slack_workspace`, the string is the only attribute of the `slack_channel` source, which is nested inside per-setting entries of the `sources` schema. Two places where this source occurs are:

```text
sources.model.slack_channel
sources.instructions.slack_channel
```